**Questions counsel may ask about a gap-surfacer report**

Gap-surfacer is the skill that tracks open policy gaps in the regulatory-legal plugin of Anthropic's claude-for-legal repository.

*Can the citations be relied on as they stand?* No. The report's own warning says that they were generated by AI in two upstream skills, reg-feed-watcher and policy-diff, and have not been checked against a primary source. It adds that such citations are "sometimes fabricated, misquoted, or stale."

*When must a rule be confirmed, and where?* Confirmation comes before closing or risk-accepting a gap, and before citing one in an attestation, board report or regulator response. The named places to check are Westlaw, the firm's research platform, or the issuing authority's website.

*Which citations should be checked first?* Those with `verify` tags, which carry higher fabrication risk. A bracketed tag such as `[web search — verify]` or `[Federal Register]` shows a citation's origin, and the skill says never to strip these tags.

*Why has nobody been reminded about a `watch` item?* A `watch` entry tracks a rule that is not final, and it receives no automatic reminder. It comes up again at a tracker review, or when a notice of proposed rulemaking (NPRM) for that regulation is logged.

*Why does the report say nothing about configuration?* Silence is the intended behavior when settings are populated. The skill reads owners and the escalation path from `~/.claude/plugins/config/claude-for-legal/regulatory-legal/CLAUDE.md` and tells Claude to raise the subject only if a needed value is blank or remains `[PLACEHOLDER]`.